A strategy consultant's client, a regional insurer, asks whether a newcomer could ever sign up enough doctors to cover the whole country, and whether adding staff would do it. Curative faced that question. CEO Fred Turner said the company signed 2,100 provider contracts in 2025, twice as many as the year before, "but at 2,000 a year, we realized it would still be a 30-year build." Anthropic's November 10, 2026 article on Curative says hiring alone couldn't close a gap that size.

Curative's answer was Gwen, an agent on Claude that works a provider deal from outreach to signature. As of that article, Curative had signed 23,000 provider contracts with Gwen and was adding 2,000 to 2,400 new contracts a week, roughly what it had signed in all of 2025.